The **Connect workload** wizard in the Claude Console sets up Workload Identity Federation (WIF) for Google Cloud. WIF lets a workload trade a Google-signed identity token for a short-lived Claude API access token. To start the wizard, open the Workload identity page at `platform.claude.com/keys/workload-identity`, click **Connect workload**, and select the **Google Cloud** tile. It walks through three steps and creates each resource: it registers the federation issuer, creates an Anthropic service account, and creates a federation rule. The Admin API accepts the same values.